`link_directories` and `target_link_libraries` are the two CMake commands that the Zoom plugin's Qt5 dependencies guide (knowledge-work-plugins repository) uses to link a Zoom Video SDK project on Linux. In `CMakeLists.txt`, the first points at `lib/zoom_video_sdk` under the project's source directory, and the second links the project against `videosdk` and five Qt5 libraries.

```cmake
link_directories(${CMAKE_SOURCE_DIR}/lib/zoom_video_sdk)

target_link_libraries(${PROJECT_NAME}
    videosdk
    Qt5Core Qt5Gui Qt5Network Qt5Qml Qt5Quick
)
```